**Q: I've been telling my class that Anthropic's AI Fluency Index covers every skill in its framework, including being upfront about using AI. Is that right?**

That needs correcting. Anthropic used the 4D AI Fluency Framework to define 24 behaviors, but only 11 are directly observable when people interact with Claude on Claude.ai or Claude Code, and the February 2026 AI Fluency Index measured only those 11.

The other 13 happen outside the chat interface, which makes them much harder to track. Being honest about AI's role in work is one of them, as is considering the consequences of sharing AI-generated output. Anthropic called these unmeasured behaviors arguably some of the most consequential dimensions of AI fluency and said it planned to assess them with qualitative methods in future work.